**Giving Claude enterprise context through a Remote MCP server**

An organization that wants Claude to work with knowledge of the company can look in the Claude marketplace for a connector built for that job. The one described with the words "Bring enterprise context to Claude and your AI tools" is Glean. The connection runs over Glean's Remote MCP server, and the listing names other AI tools alongside Claude as recipients of that context.